**I'm looking at the PayPal plugin for Claude and assumed its connector points at PayPal's sandbox server. Is that right?**

That's correct. The PayPal plugin in the Claude plugin marketplace on claude.com includes a connector named PayPal Sandbox, and it connects to mcp.sandbox.paypal.com. It is the one connection named among the plugin's included parts.

The plugin as a whole is a PayPal development plugin that works through PayPal's APIs and MCP server. If you want to confirm your own connection, the plugin's `/setup` command tests the MCP server connection and shows the active environment.